**Finding which Bundles apply to a Slack channel**

Asking the Claude Tag API for "all Bundles on this channel" is not possible, and the same goes for a workspace: the beta API, offered to Claude Enterprise organizations, provides no such endpoint. The lookup runs in the other direction. Start from each Bundle (a named set of access, connectors and repositories for example) and list the channels and workspaces it is attached to. Those attachments are called the Bundle's targets.